The Euromonitor Passport connector for Claude accepts qualitative questions as well as numerical ones. A qualitative question lets the user explore expert analysis, emerging trends, growth drivers, and competitive context. This material is drawn from Passport's narrative research, part of the global market intelligence from Euromonitor International that the connector brings into Claude.